An observability lead is told that one of the team's collectors has gone quiet. She wants to know whether trace delivery was switched off for it, and if so, whether its URL and size limit were lost in the process.

In the Anthropic Terraform provider, the `anthropic_telemetry_destinations` data source exposes a read-only Boolean at `items.traces.enabled`. It reports whether that destination receives traces. A value of false means it does not.

Her second worry has a direct answer too: a destination whose `enabled` is false keeps its other settings. The rest of its `traces` block, such as `content_mode`, `endpoint_url` and `max_content_bytes`, remains in place. This flag is separate from the item's `state` attribute, which says whether the destination receives deliveries, so she checks both.